**Q: If the `daily-production-report` skill in Claude for Manufacturing suggests a move and says every order still ships on time, that's the one I can safely accept, isn't it?**

Treat that one with the most suspicion. The skill's `reschedule-scope.md` file warns: "A proposal that claims nothing misses is the one to distrust most."

A reschedule proposal from this skill has to list every job the move pushes and where each one lands. It also has to name which commitments are still not met once the move is made. In the file's example, running job 4471 on cell B instead of cell A "pushes 4402 to second shift, where it still makes its date; 4390 now misses by one day." That gives the scheduler one displacement with its outcome and one named casualty.